Vaults in Claude Managed Agents (beta) store credentials that Anthropic manages on your behalf, and a vaulted credential is never placed in the session's sandbox. Anthropic-side proxies add it to a request only after that request has left the sandbox. The separation is a deliberate security boundary: code running in the sandbox, including scripts the agent writes itself, has no way to read the credential, even under prompt injection. The one exception is a service that sends the credential back in its response.